**Where in a privacy-legal matter do I write down who is allowed to see the files?**

That belongs in "Notes on confidentiality", the last section of the `matter.md` template used by the matter-workspace skill in the privacy-legal plugin of Anthropic's claude-for-legal repository. Every matter carries a confidentiality level of standard, heightened or clean-team. If a matter is heightened or clean-team, the notes describe why. They also record who may see the matter files.

A third item concerns cross-matter context, the practice-level setting that, when on, lets a skill read across matter folders at the user's explicit request. The notes state whether cross-matter context is permissible for this particular matter even if the setting is globally on.